The owner of a print shop wonders what test decides whether a message gets put in front of him. In Anthropic's Small Business plugin, the inbox-manager skill sorts email into three buckets, and its triage rules admit a message to the "Needs you" bucket only if the owner personally has to do something. Seven signals serve as the check: a decision only the owner can make, money moving, an unhappy customer, a hard deadline, a commitment already promised, anything legal or regulatory, and changed payment details. A routine supplier confirmation matches none of them and typically goes to "Drafted," where a reply waits for his yes. A payment dispute matches the money signal and goes to him.